**Q: We still push `chatAdvancedFileAnalysisEnabled` in our Claude Desktop MDM profile, but flipping it seems to do nothing. Is the key misspelled?**

The spelling is right, but the setting is gone. Claude Desktop v19.56994.1 (2026-12-22) removed the managed setting `chatAdvancedFileAnalysisEnabled` and marked the removal as a breaking change. The release named `desktopHome` as the setting to use instead. The old key had stopped working a few days before that release: versions from 4.16336.0 on have ignored it since December 17, 2026. So devices on a version earlier than v19.56994.1 also disregard it, as long as they run 4.16336.0 or later. Move your configuration to `desktopHome`.